**Q: Isn't a low-stakes starter agent basically a toy? I assumed it doesn't get you any closer to serious automation.**

That assumption runs against the argument in "Building AI agents for startups", Anthropic's November 2025 article. It treats starter deployments, meaning first agent projects in areas where humans already oversee the work, as training for the team. Through them, people learn how agents work, where agents struggle, and how to integrate them effectively, all without mission-critical pressure. Anthropic calls this the foundation for more ambitious applications, the ones where getting it right matters more and oversight is harder. The low stakes are what make it possible to learn those lessons cheaply before the harder work begins.